**Instructions after /compact in Claude Code**

`/compact` in Claude Code accepts instructions after the command, and whatever you write there shapes what the summary keeps. Compaction replaces the conversation with a summary and deletes the old messages, so directing it is better than running the command on its own. For example:

```
/compact Focus on the --version flag implementation
```

This tells Claude that the `--version` flag work is what the summary should center on.